**MindMeister + Claude: SWOT or OKRs supported?**

Both are. The MindMeister MCP server, which connects a MindMeister workspace to an AI assistant, lets that assistant run planning frameworks visually, laying them out as mind maps once it has been authorized. MindMeister names SWOT, OKRs, lesson plans, meeting agendas and concept maps as frameworks it supports, and it ends the list with "and more," so those five are examples and not the complete set. A teacher could ask for a lesson plan as a map, and a team lead could ask for a meeting agenda in the same form.